**Can I use Claude's Global-MMLU percentages to decide which model is best at German? I was about to sort the row and take the top one.**

Those numbers aren't built for ranking models. Global-MMLU extends the MMLU test set to 42 languages, and Anthropic reports each Claude score as a percentage of that same model's English score. Every model has its own baseline, so 99.5% for Claude Fable 5.2 in German and 99.1% for Claude Opus 5.6 in German are measured against two separate English results.

Use the data to compare languages within one model instead. Even then, treat gaps of less than about 1 percentage point as measurement noise. For Claude Opus 5.6, German at 99.1% and Japanese at 99.0% are effectively indistinguishable, while Yoruba at 97.2% sits more than a point below both.